**Q: Why do some calls to the Managed Agents memory store API on Amazon Bedrock give me the memory's text while others don't? It looks inconsistent.**

The difference comes from the optional `view` query parameter, whose default depends on the operation. In the beta memory store API on Amazon Bedrock, `view` decides whether a `memory` or `memory_version` object in the response includes its `content`, the text itself. Retrieve operations default to `full`, so the text comes back. List, create and update operations default to `basic`, which leaves the text out.

To override the default, set the parameter yourself. This update request asks for the content in its response:

```
POST /anthropic/v1/memory_stores/{memory_store_id}/memories/{memory_id}?view=full
```

On list operations, `full` limits each page to at most 20 items.